**Which organization partnered on building the Military and Veteran Family Assistant?**

Blue Star Families. The Claude marketplace listing for the Military and Veteran Family Assistant states that the connector was built in partnership with Blue Star Families and gives that organization's web address as https://bluestarfam.org/. The connector itself is an add-on that supplies Claude with a reviewed list of programs for military and veteran families, on subjects such as child care, schools, jobs and food. It is not the VA or the military, and it is currently in pilot.